**Neutralizing `CLAUDE_CODE_USE_VERTEX` from a Claude Code settings file**

`CLAUDE_CODE_USE_VERTEX` may linger as a stale export from a shell profile you don't control. A Claude Code settings file can set variables but has no way to remove one, so override it with an empty string in the `env` block:

```json
{
  "env": {
    "CLAUDE_CODE_USE_VERTEX": ""
  }
}
```

For provider selection, Claude Code treats that empty value as if the variable were unset. Subprocesses still inherit the variable with its empty value.